`usage` on `SDKResultMessage`, the final result message in the TypeScript Agent SDK, covers the main agent loop only. It excludes subagent and auxiliary model calls, and in streaming-input sessions it is per-turn. For token and cost accounting, prefer `modelUsage`, the per-model totals on the same message, which include subagent calls.

```typescript
import { query } from "@anthropic-ai/claude-agent-sdk";

for await (const message of query({ prompt: "Hello" })) {
  if (message.type === "result") {
    console.log(message.usage);      // main agent loop only
    console.log(message.modelUsage); // preferred for accounting
  }
}
```